**Packaging a translation bureau's style rules**

A subtitle bureau keeps its line-length and timing conventions in a shared document that staff paste into prompts. An abandoned prototype in the repository tried to package them properly and still contains the string `skills-2025-10-02`.

Agent Skills on Claude Platform are the right container for such know-how. A skill is a folder that uses the `SKILL.md` format, with a defined folder structure and loading behavior. To work with skills programmatically, the bureau uses the Skills API, which lives at this path:

```
/v1/skills
```

New work means writing the conventions into a skill folder in the `SKILL.md` format and using the Skills API at `/v1/skills`. The prototype needs something extra: integrations on `skills-2025-10-02` have migration steps to follow, so the developer should complete those before building on the old code.